**Q: I saw something called Kolena in the Claude marketplace. What is it for?**

Kolena is a connector for repeated document review, listed in the Claude marketplace at claude.com/marketplace/plugins/kolena-connector. Its tagline is "Codify document workflows. Run them on everything. Act on what they find". The idea is that a team takes a review it performs again and again and turns it into a Kolena Agent, which is Kolena's term for a codified set of review rules applied to incoming documents. The team does this from inside Claude, and the listing offers an "Add to Claude" button for adding the connector.